Three to five paragraphs is the length requested for the opening description of a project in a build plan for Anthropic's archived long-horizon coding agent demo. Four topics belong there: the application's function and audience; its key workflows and value proposition; the architecture at a high level, meaning monorepo or separate repos and monolith or microservices; and the way frontend and backend talk to each other. This guidance appears in the `overview` element of `BUILD_PLAN_TEMPLATE.md` in anthropics/riv2025-long-horizon-coding-agent-demo.